**Troubleshooting: early support tickets after the move to unified Claude**

Unified Claude combines chat and Cowork into one experience for Claude Enterprise users. The Claude Enterprise end-user rollout kit on Claude Academy includes an IT helpdesk cheat sheet, which the internal support team should have before the pilot starts, and a rollout plan template that admins and IT use to plan the pilot and the org-wide rollout. The entries below cover three tickets a support team may see.

**"It's my start date and Claude looks the same. What do I download?"**
No download or installation is required. Confirm that the person's group has reached its start date, since the pilot group begins before everyone else, and ask them to refresh the Claude app. Note also that unified Claude isn't yet available to organizations using zero data retention for Claude Code, the HIPAA-ready configuration, or customer-managed encryption keys.

**"One of my local tools isn't working."**
Connectors, skills and plugins all carry over to unified Claude. Some local tools, however, work only while the Claude desktop app is open on the user's computer. Ask whether the desktop app is open on that machine.

**"My scheduled task didn't run overnight."**
Most scheduled tasks continue after the move without any change. The exception is a task that uses files or tools on the user's own computer. That kind of task has two requirements: the computer must be on, and the Claude desktop app must be open. Ask what the task reads or uses. If it depends on something local, check whether the machine was shut down or the desktop app was closed at the scheduled time.